**When a person knows a deadline is close, they write up what they have. Is there a way to get that behavior from Claude on a long agent run?**

Yes, with task budgets, a beta Claude API feature enabled by the `task-budgets-2026-03-13` header. You give a supported model such as `claude-opus-5-6` an advisory token budget for the full agentic loop, meaning all the thinking, tool calls, tool results and output it takes to handle one user request. The model receives a running countdown of what's left and uses it to prioritize work. As the budget runs down, `claude-opus-5-6` aims to finish gracefully, for instance by summarizing its findings or reporting progress, instead of cutting off mid-action. The budget is advisory: it guides the model's own pacing.